Orchestrator-subagent, the pattern in which a coordinator dispatches bounded subtasks to other agents, is the starting point that Anthropic recommends for most multi-agent use cases. The April 10, 2026 post "Multi-agent coordination patterns: Five approaches and when to use them" gives the reason: "It handles the widest range of problems with the least coordination overhead." After adopting it, teams are advised to observe where it struggles and then evolve toward other patterns as specific needs become clear.